**The duplicate started in the main project folder**

Sofia created a second git checkout for a hotfix, changed into it, and launched Claude Code there. After duplicating the conversation, she notices that the copy started in the main project folder.

This is the expected behavior of `/fork`, which copies a conversation into a background session in agent view (research preview). When a session was launched inside a linked worktree of a repository that has a main working tree, the copy starts in that main working tree. Unless it edits in place, it is instructed to create a worktree of its own before changing code. The confirmation ends with `runs in the origin tree`.

In this case the copy gets no instruction to base its new branch on hers, unlike a copy of a session that moved into its worktree after starting.